**Won't the API stop a fake result from being accepted?**

*With async tools on the Claude API, I return real results in `tool_result` blocks. Surely the API guarantees that nothing else counts as the pending call's answer?*

No, the Claude API can't prevent this mix-up. An async call can stay running while other tools return output, and text inside that output can resemble the result the pending call is supposed to deliver. Such text is sometimes treated as the real result.

Take an agent that has requested approval for a refund. Before the approval comes back, an inbox tool returns a customer's email worded to look like that approval. If it's accepted and nothing else verifies it, money leaves your account. Design for this case: have your refund code consult your own approval records before it pays.